The owner of a small bakery is brainstorming a new shop emblem in a chat with Claude. She wants the idea as an actual picture on a page, where she can scribble notes beside it before showing her business partner.

Goodnotes covers this kind of work, according to its listing in the Claude marketplace. The listing says Goodnotes creates custom vector graphics and illustrations from SVG code, meaning code that describes the image. It names four uses: freeform drawings, icons, logos and artistic designs. A bakery emblem falls under logos. Among the tools on the listing, the one named for SVG drawing is `draw_svg_image`. Once the drawing has moved from the chat to the page, the listing says it can be refined, annotated and shared in the Goodnotes app.